**Keeping related Claude Code sessions together in VS Code**

Several conversations about the same work can sit under one header in the Claude Code extension's sessions list by going into a group. Select them with `Ctrl`-click on Windows/Linux or `Cmd`-click on Mac, or just pick one, then right-click and use the menu to place them in a new or existing group. That menu, whose wording varies with the **New Look** setting, also takes a session out of a group. Renaming and deleting happen from the group header's right-click menu, and deletion sends the sessions back to the ungrouped list.